**I'm setting up alerts for broken marketplace syncs. One marketplace shows `sync_status: null` forever. Is it stuck?**

Look at its `source` first. In the Claude Enterprise Plugins API, a plugin marketplace's `sync_status` is `null` until a synchronization is first attempted, and that never happens for a marketplace whose source is `manual`. A permanent `null` there is normal.

After an attempt, the field reports the outcome of the most recent synchronization: `success`, `in_progress`, `failed_content`, `failed_transient`, `failed_auth`, or `failed_limits`. For alerting, match the four `failed_` values. You can read the field from `GET /v1/organizations/plugin_marketplaces/{marketplace_id}` with the `read:plugins` scope.